Rafael consults for several clients, each hosting Claude through a different cloud. He launches Claude Code without choosing a model and keeps landing on different ones, so he has started keeping a sticky note of guesses.

The `default` model in Claude Code depends on the provider:

- On Claude Platform on AWS, Claude Models on Google Cloud (Anthropic managed), and Google Cloud's Agent Platform, it is Opus 5.6.
- On Amazon Bedrock, it is Opus 5.6, or an earlier Opus on Mantle or where the region keeps an older version.
- On Microsoft Foundry, it is Sonnet 5.6.
- On a Claude apps gateway, it is the Opus or Sonnet version that the gateway sets.

Other configuration can change the result; managed settings that enforce the `availableModels` allowlist, for example, can send `default` to another listed model. Rafael can run `/status` to see the current model and `/model` to change it.